Marta runs product for a small team that has built a whiteboarding tool that opens inside Zoom meetings. She wants it listed where Zoom customers find apps, and she asks her engineers what has to be true before it can be approved.

The partner-built Zoom plugin for Claude, in the GitHub repository anthropics/knowledge-work-plugins, has a security guide for the Zoom Apps SDK that answers this. It says Zoom Apps must meet security requirements for Zoom Marketplace approval, and it covers four areas: required HTTP headers, Content Security Policy (CSP) configuration, cookie security and token storage. Marta can split the work along those lines. Someone checks the headers sent on every response, someone confirms that the CSP lets Zoom embed the app, someone reviews cookie settings, and someone makes sure OAuth tokens are kept on the server.